Elixir LS, a Claude Code plugin for Elixir projects, adds three capabilities when it is enabled. Claude Code gains access to real-time compiler diagnostics, to code navigation, and to language-aware analysis. All three are powered by ElixirLS, the Elixir language server that the plugin integrates with Claude Code, and they depend on the plugin being enabled.